What users see first in an interface should be the information that matters most. A builder reviewing AI's work can check for this by comparing what appears first with what is most important. In Claude Academy's "AI Fluency for Builders" course, the lesson "Discernment for user experience" includes this check among its four evaluation criteria under the name Information Hierarchy.